A newly hired quality engineer opens the corrective-action report drafted for her and notices that two of its eight sections have structure but no content. She assumes something went wrong.

The draft is as intended. In step 6, the `inspection-to-capa` skill in Claude for Manufacturing drafts the 8D, a report with eight disciplines numbered D1 to D8. D1 to D5 and D7 are populated from the evidence gathered earlier in the chain. D6 and D8 stay as empty, structured placeholders.

The skill leaves those two open because they need a real-world outcome and a human signature, and neither exists at drafting time. Its quick-start summary states the rule in one line:

```
→ 8D: D1-D5 and D7 populated. D6 and D8 stay empty placeholders
```